**Q: Once the books are reconciled, what exactly does the tax-prep skill in Anthropic's small-business plugin hand back?**

Step 2 runs the `tax-season-organizer` skill in the chosen mode, using only the reconciled figures from Step 1, the book-closing step. On the quarterly path, the input is closed-books year-to-date (YTD) net income. The output is an estimated-payment breakdown with the due date and a full assumptions table. On the 1099 path, the input is reconciled payee-level payment detail. The output is a 1099-NEC candidate list with W-9 status, plus an action list for missing W-9s. In `both` mode you get both sets. No gate applies to producing the packet, and nothing is ever filed.